A shared artifact in Claude, such as a team doc or tracker made from a chat, can be revisited at any later time and asked about. The user goes back to it and puts a question to Claude, for example "What did the team get done this week?" Claude responds with a summary. Shared artifacts can be found again in the artifacts tab.